Activity summaries for a Claude Enterprise organization cannot be requested for any day before January 1, 2026. Every call also has to state where its range begins, as a UTC date in YYYY-MM-DD form, and that first day appears in the returned series. Both rules belong to one query parameter of the Claude API's Get Activity Summaries endpoint, `GET /v1/organizations/analytics/summaries`: the required `starting_date`. The API key used for the call needs the `read:analytics` scope.